A newsroom runs fact-gathering agents on self-hosted Claude Managed Agents, and its PostgreSQL server also hosts an analytics role for another team. The administrator long ago restricted who can connect to the agents' database. Now she is restoring a backup and has just created the second database, `<database>_restored`, that the backup loads into.

The new database starts open. Any PostgreSQL role can connect to a newly created database and read its live session text, so the analytics role could reach the restored data.

The rule for a restore is this: if the current database restricts `CONNECT` or has default privileges, repeat those settings right after creating the second database. The administrator therefore applies the same `CONNECT` restrictions and default privileges to `<database>_restored` as her next action after `CREATE DATABASE`.